For a year, Samuel has written product descriptions for his family's furniture shop by pasting details into a chat with Claude and copying the answers back into a spreadsheet. With hundreds of new items arriving, he wants a program to send those requests for him. He has never used Claude outside the chat window and assumes developer material will be over his head.

The Claude API is what lets a program call Claude, and Claude Academy has an entry point for someone in his position. The "Build with Claude" collection includes Claude API material that starts from the first API call and is meant to suit people who have only used Claude in chat. Samuel needs no earlier experience with the Claude API to begin. He can open https://academy.claude.com/collections/build-with-claude and choose the material that begins with that first call.